Who decides whether a labeled upload is refused? In Claude Enterprise Inference hooks, the organization does. Anthropic reports a Microsoft Purview label answer in each file frame, and a rule on the organization's AI security server reads `file.sensitivity_labels.type` and returns allow or deny according to its own policy, including for the answers `unreadable` and `not_checked`. That rule sits beside the server's other file rules and should be in place before **Check files** is enabled, because a server not updated for file frames normally allows them. This work belongs to the **Turn on file checks (beta)** step of setup.